**The unbroken run rule for thinking blocks**

The unbroken run rule is part of the prefix check on Claude models with preserved thinking, such as Claude Opus 5.6. Thinking blocks aren't compared as content. Instead, every block a request sends, apart from the first, must have the same previous thinking block as when Claude produced it. A request can therefore leave out the oldest blocks, the newest blocks, or all of them and still pass. Leaving out one in between fails the check.